The example `resources/read` result in the Model Context Protocol (MCP) 2026-07-28 specification contains `"resultType": "complete"`, a `contents` array, and two caching fields. The item in `contents` has `uri`, `mimeType`, and `text`. The caching fields are `ttlMs`, set to 60000 in this example, and `cacheScope`, set to `"private"`.

```json
{
  "jsonrpc": "2.0",
  "id": 2,
  "result": {
    "resultType": "complete",
    "contents": [
      {
        "uri": "file:///project/src/main.rs",
        "mimeType": "text/x-rust",
        "text": "fn main() {\n    println!(\"Hello world!\");\n}"
      }
    ],
    "ttlMs": 60000,
    "cacheScope": "private"
  }
}
```